**The `aborted` field on `SDKAssistantMessage`**

`aborted` is an optional field on `SDKAssistantMessage`, the assistant response message in the TypeScript Agent SDK. It is `true` when an interrupt or abort truncated the message before the stream completed. Such a message has no `stop_reason`, and its content may end mid-word. Messages that complete normally omit the field altogether; its declared type is `aborted?: true`. The field requires Agent SDK v0.3.214 or later.

```typescript
if (message.type === "assistant" && message.aborted) {
  console.log("Truncated before the stream completed");
}
```